`agent_id` gets no check from Keycloak when a self-hosted Claude Managed Agents deployment presents a workload authorization grant. The realm replaces that check with users: every agent and every subagent has one of its own, added without a group. On the user's **Identity provider links** tab, the administrator links the deployment's provider, enters the agent ID as **Username**, and enters the grant's `sub` as **User ID**.